**Q: Can I paste my whole `ssh` command, `-J` and all, into Claude Desktop's SSH host box?**

Not with `-J`. The **SSH host** field in Claude Desktop's Add SSH connection dialog takes three forms:

* A name from `~/.ssh/config`, such as `devbox`
* A `user@hostname` address, such as `dev@build.example.com`
* An `ssh` command that sets only a port, a user, or a key file

A command of the third kind looks like this:

```bash
ssh -p 2222 -i ~/.ssh/id_ed25519 dev@build.example.com
```

Any other `ssh` option, `-J` included, belongs in a `Host` entry in `~/.ssh/config`. Put those settings in an entry there, then type that entry's name into the **SSH host** field.